**Q: Wouldn't it be tidier to revoke the GitHub token inside `run.ts` instead of in a separate workflow step?**

It would break crash handling in Claude Code Action (anthropics/claude-code-action). The action obtains the GitHub App token early in a run and revokes it in its own `always()` step in `action.yml`, outside the main script, `src/entrypoints/run.ts`. If revocation lived in `run.ts`, it would not run when that process crashes.

SSH signing cleanup follows the same pattern: it is also a separate `always()` step in `action.yml`, and moving it into `run.ts` would likewise skip it after a crash. The repository's CLAUDE.md lists this token lifecycle among the things that will bite contributors, so leave both steps where they are.